**Background Remover (Claude marketplace plugin)**

Background Remover is a plugin listed in the Claude marketplace. It takes a photo or image from the user's MegaScenes library, cuts the subject out of it, and delivers that subject on a transparent PNG. The listing names four uses for the result: product shots, stickers, profile pictures and designs.